An administrator of a third-party (3P) Claude Desktop deployment who wants token counts to reset for all users when a calendar month begins, measured in UTC, got that option in v20.24353.0 on 2027-01-05. The release carried two warnings: a Claude apps gateway failed to start if the new key was in its configuration, so it had to stay out of there for the time being, and Linux devices needed the update before any new setting was deployed. The reset comes from setting `inferenceTokenWindowPeriod` to `monthly`, together with `inferenceMaxTokensPerWindow` and `inferenceTokenWindowHours`, the latter at 720 for older versions.